**The orchestrator pattern in Claude Managed Agents**

The orchestrator pattern is a two-model team design for Claude Managed Agents (beta), described in a Claude Cookbook notebook published July 2, 2026. It divides an agent workload by the kind of work involved. A frontier model, the orchestrator, plans the research and synthesizes the final answer, and it never touches a raw web page. Cheap worker models do all of the reading, each in its own parallel context window, and send distilled findings back for the orchestrator to combine.